Checking the result of a change to a Claude API telemetry destination means reading the 200 response. Delivery status appears under `delivery_health.traces` as `last_error`, `last_error_at` and `last_success_at`. Traces settings appear under `traces` as `content_mode`, `enabled`, `endpoint_url` and `max_content_bytes`. Headers are listed in `header_names`. The example also carries `id`, `created_at`, `updated_at`, `display_name`, `endpoint_url`, `state` and `workspaces`, with `type` equal to `"telemetry_destination"`. All of these make up the `TelemetryDestination` object that Update a Telemetry Destination returns.